**`omitOfflineAccess` in `inferenceVertexWorkforceOidc`**

`omitOfflineAccess` is a field of the `inferenceVertexWorkforceOidc` key, which configures Workforce Identity sign-in for Claude Desktop on 3P with Google Cloud's Agent Platform (formerly Vertex AI). Set it to `true` if the identity provider (IdP) rejects the `offline_access` scope on the app's client. One such case is a PingFederate public client that doesn't have the Refresh Token grant type enabled. The setting has a cost: with no refresh token, the app cannot refresh silently, and users are prompted to sign in again whenever the IdP's ID token expires, typically about once an hour.